**`managed_settings.helper.applied`, `.entry` and `.path`**

Three attributes of Claude Code's `claude_code.managed_settings_resolved` OpenTelemetry event (v2.1.274 or later) describe the policy helper. `managed_settings.helper.applied` is `"output"` while the helper's own output serves as the managed settings and `"none"` when it doesn't. `managed_settings.helper.entry` is `"policyHelper"` when Claude Code selected a `policyHelper`, and is absent when it selected none. `managed_settings.helper.path` holds the helper's configured `path` whenever a helper was selected, whether or not `OTEL_LOG_MANAGED_SETTINGS` is set.